**`structured_output` can be missing on a `success` result**

`structured_output` on a Claude Agent SDK result message holds the run's validated output, and it can be absent even when the message ends with `subtype: "success"`. In Python the value is then `None`; in TypeScript it is `undefined`. The combination means that the run completed but no validated output exists. Application code should treat such a result as a failure, and then look for the cause: a request that Claude declined, or a schema that no output can satisfy.